**Q: My old laptop ran a fairly old Claude Desktop, 6.1-something I think. After importing, a task is missing its output files. Will importing the same zip again fix it?**

You need a new export instead. Claude Desktop exports from versions before 6.6395.0 can leave out the attached files or output files of a chat or task. Those versions leave out all of a session's attached files, or all of its output files, when they total more than 100 MB.

In Claude Desktop on third-party (3P), update the old device first, then get the files with a new export. Importing the same file again is the fix for a different case, where attached files were skipped because the new device had little free disk space.